**Q: I've used the Claude API before but not the Claude Tag endpoints. Which headers should I send when attaching a Bundle?**

The Attach Bundle endpoint of the beta Claude Tag API (`POST /v1/organizations/claude_tag/bundles/{bundle_id}/targets`), which attaches a Bundle to a Slack channel or workspace, accepts two optional headers: `anthropic-version` and `anthropic-beta`. Anthropic's example request sets both, authenticates with a bearer token, and declares a JSON body:

```bash
-H 'Content-Type: application/json' \
-H 'anthropic-version: 2026-10-21' \
-H 'anthropic-beta: experimental-claude-tag-2026-10-21' \
-H "Authorization: Bearer $ANTHROPIC_API_KEY"
```

The version value there is `2026-10-21`, the beta value is `experimental-claude-tag-2026-10-21`, and the API key goes in the `Authorization` header after the word `Bearer`.